What to do, who might own it and when: those three pieces make up every prioritized action item in an account plan, written as `[Specific action] — [Owner suggestion] — [Timeline]`. Opportunities and risks must both rest on signals, with a specific next step attached to each opportunity and a mitigation attached to each risk. These entry formats belong to the template of `generate-account-plan`, the Common Room plugin command in Anthropic's knowledge-work-plugins repository.